# Row 10 versus row 11: two ways a SIEM store can lack an attestation

Both rows of the daily Security posture check's decision table point to something missing from the Activity Feed activities in your SIEM (security information and event management) store, when set against the Compliance API's Security posture endpoint. Both are Look into verdicts, and both are handled with a placeholder, a record that stands in for what is missing.

**What they share.** Read the feed again, and store and flag the placeholder only if 15 days pass with nothing arriving. The figure matches the reach of the feed's daily re-read. On your first run for the organization, skip the wait and store the placeholder with no review.

**Where they differ.**

| | Row 10 | Row 11 |
| --- | --- | --- |
| Response | `attestation` is present | `status` `failed`, `current_value` `null` |
| Newest stored activity | None, or all older than `attested_at` | None, or one that is not `control_failed` |
| 15 days start at | `attested_at` | The first run showing the `status` |

For row 10, the re-read begins at your newest stored activity for the control; with none stored, it begins at `attested_at`, inclusive. The placeholder gives way to a real activity once one arrives with a `created_at` equal to that `attested_at`.

A row 11 placeholder follows the rule it shares with rows 9 and 15. As long as it remains unresolved, the control raises no further flags. Any of three events resolves it: a newer activity arriving, the attestation showing in the response, or two runs in a row fitting a different row.